**First time using the Admin API from Python.** *How do I move a workspace's safety data off our bucket and print the resulting setting? Is there a beta flag?*

There is: `efs-2026-10-01`, for Enterprise Frontier Safeguards (EFS, in beta). Update the workspace, then read the field back after checking that both values are present:

```python
import anthropic

client = anthropic.Anthropic()

workspace = client.beta.organization.workspaces.update(
    "wrkspc_01AbCdEfGhJkLmNpQrStUvWx",
    inference_data_privacy={
        "safeguards_storage": {"type": "internal"},
        "human_review": {"type": "enabled"},
    },
    betas=["efs-2026-10-01"],
)

privacy = workspace.inference_data_privacy
if privacy and privacy.safeguards_storage:
    print(f"safeguards_storage: {privacy.safeguards_storage.type}")
```

Of the two storage fields, this request changes only `safeguards_storage`. Add `transcripts_storage` with type `internal` if it names your customer-owned bucket too. Running it takes the workspace off EFS, so first respond to open Safety Cases and wait until they close.